**`available_tools_limit_exceeded`: the 10,000-tool counts**

`available_tools_limit_exceeded` appears in `error.details.error_code` on a 400 error when a Claude Messages API request exceeds a limit of the `inline-tools-2026-09-15` beta. Two of its triggers are counts. The first is more than 10,000 deferred tools being available. The second is more than 10,000 tools defined after the first user message being available. Both are evaluated after any message in the conversation, so passing the limit at an earlier position also counts. Separate 4 MB size limits return the same code.